**I'm looking at an event where an admin allowed a plugin despite its scan, and `allowed_by_user_id` is null. How do I tell who approved it?**

Read the event's `actor`. In the Claude Compliance API (`GET /v1/compliance/activities`), a `claude_plugin_security_scan_override_updated` activity leaves `allowed_by_user_id` null on an allow, because the `actor` is the administrator who allowed the plugin version. The field applies on a revocation, where it names the administrator who had recorded the allowance.

`allowed_at`, an optional date-time string, works for both cases. On an allow it is when the allowance was recorded. On a revocation it is when the revoked allowance had been recorded, so it points back to the original approval rather than to the revocation.